Four tools are listed for one Claude marketplace app that answers questions from a user's social listening data: `brand24_topics_overview`, `brand24_project_sources`, `brand24_project_stats` and `brand24_account_events`. As the shared prefix suggests, they belong to the Brand24 app for Claude, whose marketplace tagline is "Analyze online discussions". That set of four is the complete tool list shown on the Brand24 listing.